The Google Calendar connector lets Claude view events and calendars, including shared calendars that the user has access to. Through it, Claude can create, update, and delete events, find mutual availability across attendees, manage attendee lists, and set up recurring meetings. It can also respond to invitations with accept, decline, or tentative. By default, outside Auto mode, each action that Claude takes on the user's behalf needs the user's explicit approval.